When adding sandboxed code running to a Claude API request, a developer picks among three current tool types, and any model that supports the feature will accept whichever one is chosen. The series is cumulative, with later entries extending earlier ones. Its newest member is `code_execution_20260521`, which builds on `code_execution_20260120`, which in turn builds on `code_execution_20250825`. These are the current versions of the code execution tool.